Description and Discernment, two of the four Ds in the AI Fluency Framework, form a continuous feedback and improvement loop. Description is communication with an AI about product, process and performance, and Discernment is critical evaluation at those three levels. According to Claude Academy's AI Fluency for Students course, this loop transforms AI from a tool into a thinking partner.